**Settings to drop when porting web tools to Managed Agents**

Web tool configuration written for the Messages API server tools does not transfer completely to Claude Managed Agents, which is a beta API. The domain filtering fields `allowed_domains` and `blocked_domains` exist in both places. Three other settings are unavailable on the agent toolset, so they have to be left out of the `web_search` and `web_fetch` entries there: `max_uses`, `citations`, and `cache_control`.